Plain Amazon Bedrock and Azure-hosted Microsoft Foundry both omit a group of four models from their lists for keep-tail compaction (beta), in which a summary block replaces early turns and the latest turns follow verbatim. The other platforms all include the group: Anthropic-hosted Microsoft Foundry, Google Cloud (Google managed), Claude Platform on AWS, Amazon Bedrock (bedrock-runtime) and the Claude API. The models with this pattern are Claude Sonnet 4.6, Claude Opus 4.6, Claude Opus 5.6 and Claude Fable 5.2.